# Troubleshooting the Linear bridge for Claude Managed Agents

The bridge server in the Linear quickstart of `anthropics/claude-quickstarts` connects Linear @mentions to Claude Managed Agents sessions. Its setup guide explains several failures, arranged here by symptom.

**No webhook from Anthropic ever arrives, and there is no error.**
Suspect a workspace mismatch. An endpoint registered in the Console receives events only for sessions in the same Anthropic workspace. With credentials from workspace A and an endpoint in workspace B, the result is zero deliveries, silently. Compare the workspace picker on the Console's Webhooks page with the Workspace column on your API key, or with the workspace that `ant auth login` signed you into.

**`sessions.retrieve` returns 404 or 403 in the webhook handler.**
Sessions created under other API keys in the same workspace are not readable by your key, so the handler should catch these two errors.

**`sessions.retrieve` returns 429 or a 5xx.**
These are real failures and should be retried. A handler must not swallow them along with 404 and 403.

**Linear rejects the OAuth token exchange.**
The redirect URI, which `src/oauth.ts` builds as `${BASE_URL}/oauth/callback`, goes out on the authorize redirect and again on the token exchange. It has to equal the callback URL registered on the Linear OAuth app character for character. After an ngrok URL changes, both `.env` and the Linear app need the new value.

**The callback shows "Unknown or expired state".**
The OAuth flow carries a single-use `state` value that expires after 10 minutes, so that a callback succeeds only if this server began the flow. A server restart also forgets any pending states. Start again at `/oauth/authorize`.